**What changed in Anthropic's Privacy Policy on May 1, 2025**

Section 10 of Anthropic's Privacy Policy, the part that covers legal bases of processing, received an addition that took effect on May 1, 2025. This revision came between the updates effective February 19, 2025 and the model training changes later that year. What Anthropic added to Section 10 was a reference to the Development Partner Program.